Every prompt a user types and every output the model returns crosses the network, even when the tool is installed and running on the user's own computer. Encryption via TLS 1.2+ protects that traffic in transit, and most popular VPNs and LLM proxies work with it. This is how local Claude Code communicates: the program executes locally, while interacting with the LLM requires sending data off the machine.